One Terraform edit can permanently remove a channel from Claude Tag and, in the same apply, wipe stored settings in a second channel. The second effect happens only when that channel is already set up; any of the five clearable settings (such as `instructions` or `model`) missing from your configuration gets cleared, as on a first apply. The edit in question is a change to `slack` on `anthropic_beta_claude_tag_slack_channel`, which replaces the resource. This applies to the beta Claude Tag API for Claude Enterprise organizations.